**How does Anthropic's enterprise AI readiness matrix grade risk and compliance?**

It uses three levels that move from reactive to proactive. In the readiness matrix of Anthropic's Enterprise AI Transformation Guide, an organization that is reactive and relies on manual controls scores 1-2 on risk and compliance, the "Building foundation" level. One with an established program and regular audits scores 3-4, or "Growing capability." An organization that is proactive and has automated controls scores 5-6, or "Transformation ready." Regular audits within an established program therefore mark the middle level, and automated controls are part of what marks the top.